**Why an Agent SDK session picks up a particular project's settings, skills, and storage**

Which project's settings and hooks load, where skills for the session are found, and which project a stored session is filed under all trace back to one input in the Claude Agent SDK. Claude Code derives each of them from the session's working directory. When an agent loads an unexpected project's hooks or misses a project's skills, the value to check is the `cwd` option, which both the TypeScript and Python SDKs accept and which falls back to the working directory of your process.